**Q: We're estimating latency for a few agent designs on the Claude API. Which Anthropic tool option should I expect to take the longest, and why?**

Expect that from the computer use tool (`computer_toolset_20260801`). It works by showing Claude screenshots of a desktop and carrying out mouse and keyboard actions, and Claude typically needs a fresh screenshot after each batch of actions. That makes it the slowest option as well as the most general one. Before committing to it, check whether a narrower tool covers your use case. The text editor and bash tools handle editing files and running tests, and the browser use tool handles tasks that stay inside webpages. Keep computer use for cases where nothing else fits.